A developer whose agent operates a desktop map editor has three kinds of trouble: screen grabs that fail, clicks aimed beyond the edge of the display, and keystrokes that do not go through. She is sketching a separate reply format for each.

One format covers all three. In the Claude API's computer use tool (`computer_toolset_20260801`), failed screenshot capture, coordinates outside the display bounds, and actions that fail to run all use the same error result: a `tool_result` with `"toolset_name": "computer"` and `is_error: true`. Only the message differs, and it should say what went wrong. A single Python helper is enough, with `block` being Claude's `tool_use` block:

```python
def error_result(block, message):
    return {
        "type": "tool_result",
        "tool_use_id": block.id,
        "toolset_name": "computer",
        "content": message,
        "is_error": True,
    }
```

For an off-screen click she might pass her own wording, such as `"Error: Coordinates are outside the display bounds."`